Turning off a link to a Claude chat that was shared earlier means switching the chat from "Public" to "Private." That setting lives in the visibility dropdown, which appears after opening the sharing controls. Those controls open from "Share" at the top right of the chat; when that button is missing, the "···" menu beside the title offers "Share session" or "Share chat" instead. Claude calls this unsharing a chat.